**Q: After `compaction_control` kicks in on the Python tool runner, how much of my message list is left?**

One message. Compaction replaces old conversation history with a model-written summary. With SDK-based compaction in the Anthropic Python SDK (0.74.1 or later), enabled through `compaction_control` on the beta `client.beta.messages.tool_runner`, the entire history is cleared and the task resumes from a single message holding that summary in `<summary></summary>` tags.

The Claude Cookbook tutorial "Automatic context compaction" (November 24, 2025) showed this on a support-ticket agent. The message count fell from 31 to 1 at the first compaction and from 15 to 1 at the second. The tutorial's loop detected each compaction by checking whether the count had decreased.

On Opus 4.6, server-side compaction is recommended instead, and it needs no SDK-level configuration.